Pacific Community Ventures (PCV) directs its affordable capital and mentorship to small business owners who are largely lower and moderate income, so that they and their workers gain economic mobility through good quality jobs. CEO and President Bulbul Gupta explained the focus in June 2026: half of working Americans are employed at small businesses, and they are the hardest to reach. Such businesses lack big teams or HR resources, she said, while a lot of economic mobility work concentrates on medium and larger companies.